# Interruptions in a Claude Code project: questions and answers

These answers apply to Claude Code projects, where Claude coordinates parallel sessions called threads from one conversation. Projects are in public beta on Pro, Max, Ultra, Team, and Enterprise plans.

**Does restarting Claude disturb my threads?**
No. When the project conversation shows the banner "Claude's replies aren't getting through", click **Restart Claude** on it, or open **Project settings > Advanced** and click **Restart** in the **Restart Claude** row. Claude reconnects to the conversation and threads are unaffected. A reply Claude was partway through writing is lost.

**If I mark a thread resolved, does its pull request disappear?**
It stays. For a thread built on a wrong assumption, open it from the **Threads** tab and either resolve it from its menu or tell it what to do instead. The branch and any pull request remain on GitHub until you delete them.

**Will a thread resume after hitting my plan's usage limit?**
By default, yes. Threads and the project conversation wait at the five-hour or weekly limit and continue when it resets. Turning off **Continue threads automatically when usage limits reset** in **Project settings > General** ahead of the reset stops this for the entire project, and you then resume by sending a message after the reset.

**My laptop slept while a thread ran on it. What now?**
The thread shows "Lost contact with your folder" when the local Claude Code session stops responding, typically after sleep or after the desktop app or `claude remote-control` quits. Wake the machine. If the desktop app is no longer running, reopen it and confirm that its Remote Control dropdown is on **Continue and start new sessions** or **Only start new sessions**. If the command quit, rerun `claude remote-control` in the same folder.